# Code review: a JWT assertion for an MCP background service

The change under review authenticates a service named `my-service` to a Model Context Protocol (MCP) server through the OAuth Client Credentials extension. It uses a JWT Bearer Assertion, the format defined in RFC 7523, in which the client signs a token with its private key and the authorization server validates the signature with the public key registered for that client. The authorization server's metadata gives its `issuer` as `https://auth.example.com`.

The proposed claims were:

```
iss: my-service
sub: my-service
aud: https://auth.example.com/token
exp: <expiration time>
iat: <issued-at time>
```

**`iss` and `sub`: correct.** Both hold the client ID, once as the issuer of the assertion and once as the subject being authenticated.

**`exp` and `iat`: correct.** Expiration time and issued-at time complete the five claims that an assertion typically includes.

**`aud`: change required.** The value shown is the token endpoint URL. RFC 7523 permitted that, but RFC 10070 disallows it. The audience must be the authorization server's issuer identifier, taken from the `issuer` value in its metadata, and it must be the only value. Adding the issuer alongside the token endpoint URL would not fix the claim.

```
aud: https://auth.example.com
```

**Token request: correct.** The service sends `POST /token` to the authorization server with these parameters and uses the returned `access_token` as a Bearer token in its MCP requests:

```
grant_type=client_credentials
client_assertion_type=urn:ietf:params:oauth:client-assertion-type:jwt-bearer
client_assertion=<signed JWT>
resource=https://mcp.example.com/mcp
```

The `resource` parameter names the MCP server's URI, whereas `aud` names the authorization server.